**Q: What's the happy-path check in Python before I display Claude's answer?**

Test for `end_turn`, the most common `stop_reason` in the Claude Messages API. It means Claude completed its response naturally. Then print the text blocks:

```python
import anthropic

client = anthropic.Anthropic()

response = client.messages.create(
    model="claude-opus-5-6",
    max_tokens=1024,
    messages=[{"role": "user", "content": "Name three primary colors."}],
)
if response.stop_reason == "end_turn":
    for block in response.content:
        if block.type == "text":
            print(block.text)
```

Async tools add a caveat. A tool call that you answered with `status: "running"` may still be unfinished when Claude ends its turn. This code doesn't wait for such a call, so you have to send the call's result once it's ready.